**We've used the `bedrock-runtime` SDK client for Claude for a long time and rarely upgrade. Will it handle user profile IDs?**

The latest version does. It takes the ID the same way the `bedrock-mantle` client does (in Python, a `user_profile_id` argument to `client.messages.create`), and both come from the same SDK package for Amazon Bedrock. An earlier version leaves the request unattributed to your end customer unless you add the ID yourself.

The client is `AnthropicBedrock`, with these names in other languages:

- C#: `AnthropicBedrockClient`
- Go: `bedrock.WithLoadDefaultConfig()`
- Java: `BedrockBackend`
- PHP: `Bedrock\Client`
- Ruby: `Anthropic::BedrockClient`
- Rust: `bedrock::Client`

Some models need an earlier SDK version, so check whether yours are among them before you upgrade.